A buyer asks a contract manufacturer for prices at 100, 500 and 1,000 pieces. A new hire wonders whether one middle figure would be simpler to record.

In the claude-for-manufacturing plugin's intake form contract, it would be wrong. A line item's `quantities` is a list of objects, each with `qty` and `uom`, so a range or a set of price breaks keeps its structure and is never averaged:

```yaml
quantities:
  - qty: 100
    uom: each
  - qty: 500
    uom: each
  - qty: 1000
    uom: each
```

The reason is setup cost, which amortizes across quantity. That makes quantity breaks the whole reason unit price drops with volume. Averaging them destroys the thing that `quote-build`, the skill that consumes the intake form, exists to compute.